Drop `order`, drop `page`, then follow `next_page`: that is the advice the Claude Compliance API gives a client that reads a very large local session (one running on a user's machine) with `order=desc` and reaches a page it cannot serve. The response has status 400 and type `invalid_request_error`, and it comes from `GET /v1/compliance/apps/sessions/local/{session_id}/messages`. In logs it is recognizable by its opening line, "This page of the session's transcript is too large to read, and retrying will not help." Sending the identical request again does not resolve it.